**Editing a vault through Google Cloud**

Hana's data team works inside a Google Cloud project and signs in with `gcloud`. She needs to tag her agents' credential store as production and wonders which address to call and how to prove who she is.

On Google Cloud (Anthropic managed), the vault, which stores credentials for agents during sessions in the Managed Agents beta, is updated through a URL containing the project, the `global` location and the workspace ID. The curl example takes its bearer token from application default credentials:

```bash
curl https://claude.googleapis.com/v1/projects/$ANTHROPIC_GOOGLE_CLOUD_PROJECT/locations/global/workspaces/$ANTHROPIC_GOOGLE_CLOUD_WORKSPACE_ID/invoke/v1/vaults/$VAULT_ID \
    -H 'Content-Type: application/json' \
    -H 'anthropic-version: 2026-10-21' \
    -H 'anthropic-beta: managed-agents-2026-04-01' \
    -H "Authorization: Bearer $(gcloud auth application-default print-access-token)" \
    -d '{
          "display_name": "Example vault",
          "metadata": {
            "environment": "production"
          }
        }'
```

Hana fills in the project, workspace and vault variables. In this example the workspace appears in the path, and the usual `/v1/vaults/$VAULT_ID` follows `/invoke`.